**`settings`: required twice, optional once**

`settings` (`Settings` in the C# and Go SDKs) is the object that carries setting values in write requests to the Claude Tag API (beta, Claude Enterprise only).

```json
{"settings": {"model": "opus"}}
```

Update Slack Channel and Update Slack Workspace both require it. Set Up Slack Channel accepts it without requiring it. One set of rules for changes, covering left-out, `null`, blank and refused values, applies to the object in all three operations.